`.mcp.json` at the plugin root is the default MCP config file for a plugin, according to the cowork-plugin-customizer skill in Anthropic's knowledge-work-plugins repository. A plugin can keep this config elsewhere by specifying a custom location in `plugin.json`. The skill therefore tells Claude to check `plugin.json` first when it updates the MCP config during Phase 4, and to use the root `.mcp.json` only when no custom location is given.